**A public repository paired with a credential**

Suppose an organization adds a git plugin marketplace to Claude Desktop on 3P with a credential and no pin, but the repository that holds its `marketplace.json` catalog is public. Automatic installation and automatic updates from that marketplace don't run. Existing plugins stay with their users, and manual installs and updates remain possible. To confirm that this mismatch between the credential and the public repository is the cause, an administrator looks in `main.log` for the words "anyone can read its repository".